A florist's ordering assistant sends the same 700-token block of instructions with every message. On Claude Opus 4.8 the developer considered padding it with filler so the repeated text would qualify for reuse, and she also worries about competing for capacity with the shop's other Opus 4.x jobs.

Claude Opus 5 removes both concerns. Its prompt-cache minimum, the smallest prompt that can be cached, is 512 tokens, down from 1024 on Claude Opus 4.8, so 700 tokens clears it unpadded. Its rate-limit bucket is separate from the combined Opus 4.x pool, so the assistant doesn't draw on the allowance those jobs share.

The context window is 1M tokens, both by default and at maximum, and output tops out at 128K. Fast mode for Claude Opus 5 exists on the Claude API only.